**What is needed before joining a Zoom Video SDK session on the web**

Three things must be in place before a browser app can follow Zoom Video SDK join code. The developer needs Video SDK credentials obtained from the Zoom Marketplace, a JWT token that a server has generated, and a browser no older than Chrome 80, Firefox 75, Safari 14 or Edge 80. This checklist opens the Session Join Pattern, the `@zoom/videosdk` example shipped with the partner-built Zoom plugin for Claude, which lives in the anthropics/knowledge-work-plugins repository on GitHub.